**Design note: a Go job that downloads a spreadsheet Claude produces**

*Goal.* A nightly job asks Claude to process sales figures with code execution and saves whatever files result. It uses the Anthropic Go SDK.

*Tool and endpoint.* We chose `CodeExecutionTool20260521Param`. It is non-beta, so the job calls `client.Messages.New`. The team discussed adding the advisor tool later. That struct, `BetaAdvisorTool20260301Param`, belongs to the beta namespace and is used on `client.Beta.Messages.New`.

*Naming.* Structs for Anthropic-defined tools carry a version suffix and end in `Param`, as in `MemoryTool20250818Param` and `WebFetchTool20260318Param`. Design discussions should quote the whole name, since `CodeExecutionTool20260120Param` also exists.

*Locating files.* The tool returns a `BashCodeExecutionToolResultBlock`. Because its `Content` field is a union, the job inspects `b.Content.Type` first. It then walks `b.Content.Content`, where each file that Claude wrote has one `FileID`.

```go
var fileIDs []string
for _, block := range response.Content {
    b, ok := block.AsAny().(anthropic.BashCodeExecutionToolResultBlock)
    if !ok {
        continue
    }
    if b.Content.Type != "bash_code_execution_result" {
        fmt.Println("error:", b.Content.ErrorCode)
        continue
    }
    for _, output := range b.Content.Content {
        fileIDs = append(fileIDs, output.FileID)
    }
}
```

*Saving files.* Each ID goes to `client.Files.Download(ctx, id, anthropic.FileDownloadParams{})`, which returns an `*http.Response` whose `Body` is copied to disk and then closed.

*Known limit.* The loop handles only the Bash block, which suits a request with code execution as its sole tool. If another tool that lists code execution in `AllowedCallers` joins the request, as `web_search_20260209` and later versions do by default, the job needs a second case for `CodeExecutionToolResultBlock`.